**Choosing how Claude identifies itself to an MCP server's authorization server**

During setup of a custom connector (a remote MCP server added to Claude), the recommended way for Claude to identify itself is "Use Claude's published identity (Recommended)." The alternatives are "Register automatically" and "Use your own OAuth client." All three belong to the OAuth client setting. If that setting isn't visible, check the earlier choice about how people connect: it doesn't appear with "No sign in." That earlier choice, whose other options are "Sign in now" and "Sign in when needed," is the Authentication setting.